**`execution.prompt` and `graders` in `case.yaml`**

`execution.prompt` and `graders` let a Claude Code plugin eval case (v2.1.269 or later) live entirely in `case.yaml`, with `prompt.md` omitted. `execution.prompt` holds the prompt. `graders` is a list of pass/fail checks, each with a `name` plus the same keys that a `graders/*.md` file takes in frontmatter. An `llm` grader, which is scored by a judge model, keeps its rubric in `criteria`.

```yaml
schema_version: "1.1"
name: explain-plugin
execution:
  prompt: Explain what a changelog entry should contain.
graders:
  - name: is-specific
    type: llm
    criteria: The reply gives a concrete example entry.
```